**Getting promotional credit for pull request agents on Enterprise**

An Enterprise organization looking to offset the cost of GitHub pull request agents may be able to claim a promotional offer, provided it is eligible. Eligibility, the credit amount, and the relevant dates are all set by the credit terms on support.claude.com, so those terms are where to check. The offer is promotional Claude Ship credits. Claude Ship is the name for the Code Review, PR Steward, and Claude Approvals agents.